**Quota for the default model in Claude Code on Amazon Bedrock**

Quota for the default model matters in Claude Code on Amazon Bedrock when no model version is pinned. If the account has no quota for that default, requests can fail until you either raise the quota or pin a model version. A pin is a specific Amazon Bedrock model ID set in an `ANTHROPIC_DEFAULT_*_MODEL` environment variable, for example:

```bash
export ANTHROPIC_DEFAULT_OPUS_MODEL='us.anthropic.claude-opus-4-8'
```